The lean 10-person unicorn (a very highly valued startup run by a small team) was once a scrappy underdog story and is now a deliberate plan of action, one claude.com guide asserts. Alongside that, it states that production applications are being shipped today by founders "who've never written a line of code". Both claims come from "The Founder's Playbook: Building an AI-Native Startup", which offers them in describing how AI is changing the way startups are built.